After every rejected plugin upload, a solar-panel installer's pipeline runs a cleanup job that hunts for a half-created plugin to delete. It never finds one.

The Claude Enterprise Plugins API applies one set of upload requirements to creating a plugin (`POST /v1/organizations/plugins`) and creating a version (`POST /v1/organizations/plugins/{plugin_id}/versions`). Unless a rule says otherwise, breaking one returns `400` and stores no plugin or version, so that case leaves nothing to clean up. The pipeline's effort is better spent on logging. This `400` has no `error_code`; its `message` explains what is wrong, though it might not list every problem, and a second attempt can surface another. A request body above 200 MB needs its own branch, because it returns `413` with the error type `request_too_large`. The server also makes further checks, so meeting every published requirement does not guarantee acceptance.